**Reading one day of chat project activity in the Claude API**

An organization that wants to see activity for each chat project on a particular day can request it through the Claude API's beta organization analytics. Results come back with cursor-based pagination, so a long list of projects is retrieved page by page, with a cursor tracking the place in the results. The request to send is:

```
GET /v1/organizations/analytics/apps/chat/projects
```

Anthropic's reference lists this operation under "Apps" and names it Get Chat Project Usage.